`GET /report/users` in the Zoom Meetings API gets active or inactive host reports, and its operation ID is `reportUsers`. A longer path under the same prefix, `GET /report/users/{userId}/meetings`, gets meeting reports for the user identified by `{userId}` and carries the operation ID `reportMeetings`. Both belong to the Reports tag in the Meetings reference shipped with the Zoom plugin for Claude in anthropics/knowledge-work-plugins.

```http
GET https://api.zoom.us/v2/report/users
GET https://api.zoom.us/v2/report/users/{userId}/meetings
```